**Does Claude Desktop 3P encrypt API keys and tokens at all?**

Some of them. Claude Desktop on third-party (3P) uses the operating system's secure storage to encrypt certain credentials. Two examples are the API keys saved from the in-app configuration window and the OAuth tokens of managed MCP (Model Context Protocol) servers. The API keys in locally authored configuration files are encrypted where the app can use the device's secure storage.

This doesn't cover every secret. On Windows and Linux, the app leaves the user's sign-ins to plugin servers and secret plugin settings entered in **Code** unencrypted, and conversations and settings aren't encrypted on any platform. Those files rely on full-disk encryption, such as FileVault or BitLocker.